While trimming an IAM policy down to the actions that look essential, a cost analyst named Mei keeps only the two that invoke models. The policy belongs to the company's Claude apps gateway, which sends inference through Amazon Bedrock, and she wants to avoid paying for anything unnecessary.

One more action serves that goal. The gateway's AWS principal should have `bedrock:CountTokens` on the foundation-model ARNs, which lets the gateway count input tokens on a Bedrock upstream (a `provider: bedrock` entry in `gateway.yaml`). If the permission is omitted, the gateway or Claude Code can send a billed model request to get a count.

For the built-in catalog in US regions, the foundation-model ARN is `arn:aws:bedrock:*::foundation-model/anthropic.*`. Mei grants it alongside `bedrock:InvokeModel` and `bedrock:InvokeModelWithResponseStream`, which are needed on both inference-profile and foundation-model ARNs.